**Decision guide: what follows an oncall-kit replay**

In Phase 3 (Validate) of the oncall-setup skill in Anthropic's oncall-kit repository, Claude replays held-out incidents, which are resolved incidents the draft playbooks were not built from, and each diagnosis is graded correct (✅), partially correct (⚠️), wrong (❌) or harmful (🚫). The outcome decides the next move.

**What do you read first?** Open `eval/replay-results.md`. It holds the grade table, links for each incident and, for every ❌ or 🚫, the playbook change that would have prevented it, written as a proposed diff.

**Are at least 70% of grades ✅ or ⚠️, with zero 🚫?** The gate passes and Claude asks to proceed. The skill presents the percentage as a smoke test rather than statistics, since one grade swings about 14 points with 5–10 holdouts. It treats the incident-by-incident review of each ❌ and 🚫, with its diff, as the real content of the gate.

**Did the replay fail?** Claude applies the proposed playbook diffs with human review and re-runs with fresh holdouts. The instruction is "Never lower the bar."

**Did it fail with no fresh holdouts left?** A team with thin history does not re-test on incidents the playbooks have now seen. It goes to shadow with the alert-watch routine in review-only mode.

**When does shadow end?** The skill calls the shadow period the real quantitative gate and recommends it for the alert-watch routine in Phase 4. Diagnoses post to a review channel or thread and are graded daily. Exit depends on evidence, not the calendar, and promotion to live follows the shadow-exit bar in `eval/replay.md`. If the channel saw too few alerts, shadow is extended and the routine is not promoted. The handoff, a read-only weekly report, goes live immediately.